**Q: Forty call sites in our Python codebase, and our organization-scoped Claude key wants a workspace header on each. Please tell me I don't have to edit all of them.**

You don't. The Claude Python SDK lets you set the header once, when you construct the client, using `default_headers`:

```python
workspace_client = Anthropic(
    default_headers={"anthropic-workspace-id": "wrkspc_01AbCdEfGhJkLmNpQrStUvWx"},
)
```

Every request made from `workspace_client` then carries `anthropic-workspace-id`, which satisfies the rule that a Developer API key scoped to the organization names a workspace on each Claude API request. Put your own workspace ID in place of the sample value, and make sure the call sites share this client. Admin API requests refuse this header, so don't route them through a client that sends it by default.